**Q: Did the MCP skills group deliver the spec it was aiming for? I thought the goal was a brand-new primitive for skills.**

It delivered the specification, but the goal is defined differently. The Skills Over MCP Working Group's specification success criterion is a published Resources-based Skills extension, and it was achieved with Final SEP-2640, merged on September 13, 2026. The idea of a new primitive appears in the title of an earlier proposal, SEP-2076, "Agent Skills as a First-Class MCP Primitive". Discussion on it raised open questions about whether existing Model Context Protocol (MCP) primitives suffice or what conventions to standardize, and the group emerged from that discussion. The published extension is `io.modelcontextprotocol/skills`, maintained in modelcontextprotocol/ext-skills.